**Does usage analytics touch standalone Claude Code?**

*We manage Claude Desktop on 3P from the Enterprise Admin Console and have usage analytics on. Some engineers run Claude Code outside the desktop app. Is anything about that recorded?*

Yes. For as long as usage analytics is on, Anthropic records settings downloads made by Claude Code outside Claude Desktop. Every download record includes the user's Claude account ID, the time, and the Claude Code version. These records come in addition to the session, token and estimated-cost counts that users' apps report under usage analytics. The recording applies to organizations that manage Claude Desktop in third-party (3P) mode from the Enterprise Admin Console and have turned usage analytics on.